**Does attaching a document give me citations, or is there more to set?**

*Chatty question, sorry. I've got a handbook going into my request as a `DocumentBlockParam`, and I'd love for Claude to point at the passages it used. Am I missing a line?*

One property on the document does it. In the Claude API C# SDK, set `Citations = new CitationsConfigParam { Enabled = true }` on the `DocumentBlockParam` that Claude should cite:

```csharp
new DocumentBlockParam
{
    Source = new PlainTextSource("Orders placed before noon ship the same day."),
    Title = "Handbook",
    Citations = new CitationsConfigParam { Enabled = true },
},
```

The setting is made per document, so it belongs on each document block that you want cited. In the response, read the results from `TextBlock.Citations`, which is null when a block cites nothing.